**One domain list per web tool entry**

Each web tool entry in a Claude Managed Agents toolset (beta header `managed-agents-2026-04-01`) can permit named hosts or exclude named hosts, but it cannot do both. The rule is per entry, so search and fetch may use different kinds of list, as in these Python `configs`:

```python
"configs": [
    {"name": "web_search", "allowed_domains": ["arxiv.org"]},
    {"name": "web_fetch", "blocked_domains": ["ads.example.com"]},
]
```

Putting the two lists on the same entry gets the request rejected with a 400 `invalid_request_error` whose message includes `Only one of allowed_domains or blocked_domains may be set.`